Choosing between 5 minutes and 1 hour of prompt cache lifetime comes down to which value a Go program builds for the Claude API. The shorter TTL (time to live) is the default and comes from `anthropic.NewCacheControlEphemeralParam()`. The longer one requires spelling out the `TTL` field, as on this system prompt block:

```go
System: []anthropic.TextBlockParam{{
    Text:         longSystemPrompt,
    CacheControl: anthropic.CacheControlEphemeralParam{TTL: anthropic.CacheControlEphemeralTTLTTL1h},
}},
```

In both cases the Claude Go SDK field that receives the setting is `CacheControl`.